Artifacts are web pages hosted on claude.ai that Claude can publish when asked through Claude Tag in Slack. Under the **Channel only** value of **How should Claude work in channels with guests**, Claude doesn't publish them while a guest is present in the channel. To have Claude publish a page, make the request from a channel without guests. **Channel only** takes effect where the **New** Claude Tag version answers.